**Known catches before adopting automatic context summaries**

*I'm writing a design doc comparing ways to keep long Claude conversations manageable. What are the downsides of the token-triggered option?*

Threshold compaction, the beta feature in which the Messages API summarizes older context once input reaches a token trigger, currently has two limitations.

First, you can't choose the summarizer. Whichever model the request names also writes the summary, so a Claude Opus 5.6 request gets a Claude Opus 5.6 summary, and handing that job to a different or cheaper model isn't an option.

Second, defining `tools` can make compaction fail. The requested model occasionally calls a tool rather than summarizing, which leaves a `compaction` block with `content: null`. An `instructions` prompt forbidding tool calls prevents this, though message threads don't accept `instructions`.